Replying to a customer, leaving an internal note, or checking teams and statuses are routine help desk jobs, along with searching, reading, creating and updating support tickets. Claude can do each of them in a Chatbase workspace once it is connected to that workspace. The connection is the Chatbase MCP (Model Context Protocol) server, listed as the Chatbase plugin in the Claude marketplace, which groups these tasks under help desk ticketing.